**Q: I just inherited our Zoom Phone setup and want to export how it's all organized: users, sites, roles, plans and so on. What permission gets me that?**

The classic OAuth scope `phone:read:admin`, described as "View all users' phone information", is the one to examine. The Classic OAuth Scopes reference in the Zoom plugin, found in Anthropic's knowledge-work-plugins repository, associates it with reading phone users, phone sites, phone roles and their members, setting templates, calling plans and billing accounts. It also covers directories, external contacts, blocked lists, alert settings and SMS campaigns. For overall configuration, the listed APIs include List an account's Zoom Phone settings and Get phone account settings.